**Claude Science Rollout: A Phase-by-Phase Timeline**

Anthropic's Claude Science product guide describes a sequence that it says most successful rollouts will follow. Claude Cowork and Microsoft 365, the document-facing Claude surfaces, come online alongside this sequence as adjacent functions ask for them.

**Phase 1: Foundation.** Because Claude Science runs locally as a daemon (a background process), the opening task is to put it beside the right data and compute, not to stand up cloud tenancy. Most research organizations decide where the daemon will be hosted and check that scientists can reach that host from a browser. They also identify 2–3 champion groups in computational biology or bioinformatics, each with a motivated lead already pushing on AI and work that is analysis-heavy and standard-shape. In early access at Anthropic, the guide reports, wet-lab scientists and principal investigators (PIs) follow quickly after seeing a colleague run an analysis they could not have run themselves.

**Phase 2: Pilot.** One or two computational groups run real analyses on real lab data, with weekly check-ins. Three metrics are tracked against criteria set upfront: cycle time (the most common, comparing an analysis's duration before and after Claude Science on the same dataset class), keep-rate (how often a scientist or PI trusts a result without redoing it by hand), and cold-reproduce rate.

**Phase 3: Scale.** The rollout extends across R&D. Saved skills compound because much computational biology shares structure: a single-cell skill from oncology is most of the way to one for immunology. The guide expects skills shared across therapeutic areas, new hires starting on day one with the lab's encoded pipelines, and fewer "can someone help me run this" requests reaching the bioinformatics core.